Claude Fable 5.2 and Claude Mythos 5.2 have fast mode in Messages API requests on Claude Models on Google Cloud (Anthropic managed). Claude Opus 5 lacks it there; its fast mode is limited to the Claude API, in both Messages and Managed Agents. Claude Opus 4.6 goes further and answers `speed: "fast"` with a 400 on the Anthropic-managed platform. Claude Opus 5.5 is supported too, and for all remaining models fast mode on this platform is unconfirmed.